`scripts/evaluation.py` in Anthropic's mcp-builder skill can evaluate an MCP server that is already running over SSE (Server-Sent Events) or Streamable HTTP. The server must be started first. The `-u` flag gives its URL, and `-H` adds an HTTP header, repeated when more than one is needed. In this SSE example the URL and token are placeholders:

```bash
python scripts/evaluation.py \
  -t sse \
  -u https://example.com/mcp \
  -H "Authorization: Bearer token123" \
  -H "X-Custom-Header: value" \
  evaluation.xml
```

For a Streamable HTTP server, the transport flag becomes `-t http`.